Employees at a furniture retailer tell the help desk lead, Priya, that their blocked Claude requests used to end with a note pointing to the IT ticket queue, and now show different wording. She wants to see what text was configured at each change.

The Compliance API activity feed records this. Inference hooks send prompts to the organization's own endpoint, whose verdict can block a request, and each configuration save appears as an `inference_hooks_config_updated` activity:

```
GET /v1/compliance/activities?activity_types[]=inference_hooks_config_updated
```

Priya reads `deny_message`, the administrator-written text shown at the end of the error message when the Inference hooks policy blocks a request, as configured after that change. A null value means the built-in default message is in effect. An empty string means the administrator configured an empty message, so no text is appended. Her script should treat those two values differently.